Getting a weekly briefing without prompting for it requires settling when it runs and how it reaches you. Give Claude the timing, for instance Mondays at 9 a.m. For delivery, ask for its three best recommendations along with the condition that would make each the right choice, and then have Claude build the agent. A plan that cannot schedule work leaves a fallback: start the skill manually every Monday. This is how AI Fluency for Scientists (beta), a Claude Academy course, turns a weekly report skill into an agent.